**`models[]` and `speeds[]` on Get Cost By Dimension**

`models[]` and `speeds[]` are filters on the Claude API's beta endpoint `GET /v1/organizations/analytics/cost`. The first lists the models to include and covers all models when omitted. The second selects an inference mode, either `fast` or `standard`. Their matching dimensions are `group_by[]=model` for per-model values and `group_by[]=speed` for per-mode values. Organizations with HIPAA readiness enabled cannot use this endpoint; their requests return a 400 error.

```http
GET /v1/organizations/analytics/cost?starting_at=2026-09-01T00:00:00Z&models[]=<model>&group_by[]=speed
anthropic-beta: analytics-usage-cost-2026-08-24
```